**Getting a company's knowledge in front of a model**

Priya maintains an internal assistant at a logistics firm. Staff keep pasting shipment notes, reusable instructions and lookup results into the chat by hand, and she wants a structured way to supply that material.

The Model Context Protocol (MCP) puts this job on servers. In the MCP specification version 2026-07-28, servers provide the fundamental building blocks for adding context to language models. These building blocks are called primitives, and they enable rich interactions between three parties: clients, servers and language models.

Priya therefore plans an MCP server and sorts the pasted material into its primitives. The reusable instructions become Prompts, which are pre-defined templates. The shipment notes become Resources, which are structured data or content. The lookups become Tools, which are executable functions that let the model retrieve information or perform actions.